# How to start a browser driver in Python or TypeScript

Claude's browser use tool (`browser_toolset_20260801`) defines member tools such as `navigate`, `read_page` and `screenshot`, but Anthropic runs none of them. You supply the code that controls the browser, called the driver or executor. These steps lead to a first version.

1. **Use the SDK toolset.** Anthropic's Python and TypeScript SDKs include a browser toolset class, which is in beta. With it, the SDK runs the loop and applies the checks you configure.

2. **Pick a driver.** You can begin with a partner's driver, or write your own in Python or TypeScript.

3. **Read the example before writing your own.** The `browser-toolset` directory of the `anthropics/claude-quickstarts` repository on GitHub holds a minimal driver in both languages for the SDK's browser toolset. It operates Chromium over the Chrome DevTools Protocol. Treat it as reading material, since it isn't production code.

4. **Borrow the computer use guidance.** The advice written for the computer use tool, Claude's desktop control tool, is valid for browser executors too. It covers optimizing model performance with prompting, managing screenshot history, and three implementation practices: action delays, action validation and logging.

5. **Plan for whole inputs if you stream.** When a request with the browser toolset is streamed, every member call's `input` shows up in one complete `input_json_delta`. A progress display that expects a URL or typed text to appear in fragments will receive the full value at once, so show the action when that single delta arrives.